**Briefing: The Editorial Stance of the morning-note Skill**

**What it is.** morning-note is a skill in the earnings-reviewer agent plugin of Anthropic's GitHub repository anthropics/financial-services. Its file is `plugins/agent-plugins/earnings-reviewer/skills/morning-note/SKILL.md`. With it, Claude drafts short notes on overnight developments, trade ideas and key events for the stocks an analyst covers, shaped for the 7am morning meeting. The skill wants those notes tight, opinionated and actionable.

**How it is triggered.** The listed phrases are "daily note", "morning call prep", "trade idea", "what happened overnight", "morning meeting" and "morning note".

**What it asks of the writing.** Beyond layout, the skill sets rules of judgment:

- *Take a position.* It regards a note that merely summarizes news, with no view attached, as useless.
- *Put the headline first.* The most important development opens the note and is not buried lower down.
- *Filter.* Earnings and mergers and acquisitions (M&A) count as actionable events. Minor analyst notes and non-events count as noise, and Claude is told to tell the two apart.
- *Admit errors.* A call that proves wrong should be owned in the following morning note. The skill's stated reason is that "credibility matters more than being right every time."

**What it does not do.** According to the repository, nothing in it constitutes investment, legal, tax or accounting advice. The agents draft analyst work product for a qualified professional to review. They do not make investment recommendations or execute transactions, and users are responsible for verifying outputs.